The admin dashboard of a ferry-booking service shows a grey "stopped" badge next to its timetable-checking agent. Staff keep asking whether a colleague stopped it or something broke, and the developer has been tracking the answer in a spreadsheet.

Claude Managed Agents (beta, header `managed-agents-2026-04-01`) already stores that answer. A scheduled deployment, which starts agent sessions on a cron schedule, has a `paused_reason` field. After a pause call, the field holds:

```json
{"type": "manual"}
```

When a failed run pauses the deployment automatically, `paused_reason.error.type` mirrors that run's `error.type`. A run that failed with `agent_archived_error`, for example, leaves the same value in `paused_reason.error.type`. Unpausing clears `paused_reason`.

The dashboard can read the field and label the badge either as a deliberate pause or with the error type that caused it.